Someone handling IP work alone who needs a licensed professional is advised to start with their regulator's referral service: the Law Society in Canada, Australia, Ireland, Northern Ireland or Scotland, the SRA or Bar Standards Board in England & Wales, or the state bar in the US. IP-specific referral lists are kept by CIPA/ITMA (UK) and by state IP law associations and the ABA IP section (US), while local law school IP clinics can help small businesses. This guidance is what Anthropic's ip-legal plugin gives, through its `cold-start-interview` skill, to non-lawyers without regular attorney access.